**Dropped thinking blocks on a fallback attempt**

Dropped thinking blocks are blocks of earlier reasoning that the Claude API removes because the model handling the request can't read them. The removal raises no error, and the blocks aren't billed. This is what happens when a permitted fallback model takes over a refused request: none of those models can read the thinking of the model that declined. If Claude Opus 5 declines and `claude-opus-4-8` steps in, Claude Opus 4.8 answers without Claude Opus 5's reasoning.